**Q: I'm a bit nervous about calling Claude into a public Slack thread. What if it posts something half-baked in front of the whole team before I've even seen it?**

A: It won't post first. When you ask Claude in Slack, the app Anthropic introduced on October 1, 2025 to add Claude to a Slack workspace, for help in a public thread, it drafts its response privately. You then have three options before anything is shared with your team: review the draft, edit it, or regenerate it to get a new version. Anthropic describes this private drafting step as the way you stay in control throughout the process of using Claude in a public thread.